The `actor` object in a Compliance API `Activity` record identifies who acted, and the top-level `type` names the event. In this excerpt of an example `claude_chat_created` event, the actor is a `user_actor`:

```json
{
  "actor": {
    "type": "user_actor",
    "email_address": "user@example.com",
    "user_id": "user_01TuVwXyZaBcDeFgH2JkLmN4",
    "ip_address": "192.0.2.34",
    "user_agent": "Mozilla/5.0..."
  },
  "type": "claude_chat_created"
}
```

The full example record also carries `id`, `created_at`, `organization_id`, `organization_uuid`, `claude_chat_id`, and `claude_project_id`.